**Keep or change? Trying an OpenAI tool-calling wrapper on Claude**

Many teams have a wrapper around an official OpenAI SDK that signs requests, runs tools, retries and records failures. Anthropic's OpenAI SDK compatibility layer lets such a wrapper try the Claude API at `https://api.anthropic.com/v1/`. The layer is designed primarily for evaluation, and the native Claude API gives access to the full feature set. Each part of the wrapper gets its own verdict.

**Model selection: change the names only.** Any Claude model can be tried, because OpenAI SDK compatibility covers every model. The Claude API lists it under the Messages API as Available for all models.

**Credentials: keep the header, swap the key.** The `authorization` header is fully supported. Use a Developer API key from the Claude Console, and add `anthropic-workspace-id` to every request if it is a personal or service account key scoped to the organization.

**Tool dispatch: keep the reader.** A tool call is the model's request to run a function that the developer defined. Claude's calls come back in `choices[].message.tool_calls`, which has full support. Note that `strict` on a tool definition is ignored, so strict schema validation requires structured outputs on the native Claude API.

**Retry delay: keep.** Code that waits according to `retry-after` continues to work, as that header is fully supported.

**Tracing: check the header name.** A wrapper that records `x-request-id` already captures the Claude API request ID. One that looks for `request-id` must switch, because `x-request-id` replaces it here.

**Error handling: keep the parser, drop the text matching.** Errors arrive in a format consistent with the OpenAI API, so structural parsing stays. The detailed wording differs from OpenAI's, which makes any branch on message text unsafe. Send the message to logs for debugging and use it for nothing else.